Franklin Templeton Funds and Insights is a Claude marketplace connector for public Franklin Templeton fund information and published investment insights. Its listing says that responses provide the source links, dates and disclosures that are available. The listing also sets out a limit on time range: "Insights coverage is currently focused on the last three months."